`repo` is the GitHub token scope required for creating pull requests and cloning private repositories in Claude Managed Agents (beta). Issues accept a second option:

| Action | Required scopes |
| --- | --- |
| Clone private repos | `repo` |
| Create PRs | `repo` |
| Read issues | `repo` (private) or `public_repo` |
| Create issues | `repo` (private) or `public_repo` |

Use a fine-grained personal access token limited to the minimum required permissions, and avoid tokens with broad access to your GitHub account.